A Mac user who manages software with Homebrew can get Anthropic's command-line client for the Claude API by running `brew install anthropics/tap/ant`. Developers on Linux or in WSL (Windows Subsystem for Linux), and Mac users who prefer to skip Homebrew, download a shell script with curl and pipe it to `sh`:

```bash
curl -fsSL https://platform.claude.com/install/ant.sh | sh
```

The program that both routes provide is the `ant` CLI.